**Q: Does an agent read every Agent Skill in full as soon as it starts?**

It does not. Agents load Agent Skills through progressive disclosure, meaning that a skill's content is brought in step by step as it becomes needed. There are three stages. Discovery happens at startup and loads only each skill's name and description. Activation follows when a task matches a skill's description, and it brings the full `SKILL.md` instructions into context. Execution is the last stage, in which the agent follows those instructions and optionally runs bundled code or loads referenced files. The order to remember is discovery, activation, execution.